**Telling apart the causes of a failed Zoom create-meeting request**

To work out why Zoom rejected a new meeting, the Zoom plugin's meeting lifecycle example inspects `error.message`. A validation problem, for which it suggests checking things like the `start_time` format or the `type` value, is recognized by the words `Invalid field`. An invalid `userId` is recognized by `User does not exist`. Anything matching neither phrase is thrown on to the caller. The example, stored in the plugin's rest-api skill in Anthropic's knowledge-work-plugins repository, places this `catch` logic under the heading "Validation Errors".

```javascript
if (error.message.includes('Invalid field')) {
  console.error('Validation error:', error);
} else if (error.message.includes('User does not exist')) {
  console.error('Invalid userId');
} else {
  throw error;
}
```